An archivist digitizing a museum's postcard collection has a folder of scanned JPEGs and wants Claude to describe them. His first Python attempt puts the file path into the request, and he realizes he needs to send the picture's contents somehow.

For a file on disk, the Claude Cookbook image tutorial (March 3, 2024) converts it to a base64 string, a text form of the file's bytes, for the Claude API. It opens the file in binary mode with `"rb"`, reads the bytes, encodes them with `base64.b64encode`, and calls `.decode("utf-8")` to turn the result into a string:

```python
import base64

with open("postcard.jpeg", "rb") as image_file:
    binary_data = image_file.read()
base_64_encoded_data = base64.b64encode(binary_data)
base64_string = base_64_encoded_data.decode("utf-8")

image_block = {
    "type": "image",
    "source": {"type": "base64", "media_type": "image/jpeg", "data": base64_string},
}
```

The finished string fills the `data` field of the image's `source`, and that block goes into the user message's `content` list in the Anthropic Python SDK call.